**My OpenTelemetry Collector listens on 4318 as usual. Can I just point the Claude API at that?**

Not in that default configuration. A Claude API OpenTelemetry destination, the setting that tells the API where to deliver spans, needs an OTLP/HTTP endpoint at an HTTPS URL on port 443, and that endpoint must accept protobuf encoding. The Collector's OTLP/HTTP receiver uses port 4318 by default, which doesn't meet the requirement.

There are two ways to fix it. Reconfigure the receiver so that it accepts HTTPS on port 443, or leave the Collector on its port and put a load balancer or reverse proxy in front of it to provide the HTTPS endpoint on 443.